Pricing the tail means running a cost comparison of Claude models on the hardest tenth of a workload, not on its median task. Typical tasks separate models poorly: all candidates look alike there, and the cheapest one appears to win. The bill, however, is set by the tasks the cheap model fails. A failed attempt still bills its tokens, and then the retry bills again, so a comparison has to include the difficult cases to rank the models correctly.